**Lab exercise: from a local test tunnel to a Managed Agents session**

*Goal:* stand up an MCP tunnel, the research preview feature of Claude Platform that connects a workspace to private Model Context Protocol (MCP) servers, and attach one server to an agent in Claude Managed Agents.

**Part 1: get a tunnel running.** Follow the MCP tunnels quickstart, which uses Docker Compose and a sample MCP server. Newcomers should begin there before configuring a production deployment, since no path to a working tunnel is shorter. Manual credentials, meaning a tunnel token and a server certificate that you supply yourself, are appropriate while testing.

**Part 2: attach the server.**

1. Open the Sessions page of the Claude Console, `platform.claude.com/sessions`, and create a session.
2. Select **Create new agent**, which lets you edit the MCP server list.
3. Click **MCP server** under **MCP servers** and open the dropdown. Look at the top, above the public connector catalog, where tunnels from the session's workspace appear if they have at least one active certificate.
4. Select your tunnel. Enter the **Subdomain** that the proxy (Anthropic's routing component in your network) maps to the server, and the **Path** that the server expects.
5. Read the **Resolves to** line to see the exact URL.

**Part 3: plan production.**

*Your team runs Kubernetes. What changes?* Install with the Anthropic Helm chart, and use programmatic access through Workload Identity Federation, because a Kubernetes cluster is an OIDC identity provider. Cloud IAM and SPIFFE qualify as well.

*Your team has one VM and no OIDC identity provider. What changes?* Docker Compose remains the choice for a single host, and manual credentials remain the choice for setup.